The studio behind a reading game for eight-year-olds has approved collecting a new kind of data from players and changed how parents confirm consent. Its privacy lead wants to know whether what parents were told still matches.

If the regulatory footprint in the plugin's config lists COPPA, which covers an operator of a service directed to children under 13, the policy-monitor skill from the privacy-legal plugin in Anthropic's claude-for-legal repository compares outputs against two notices: the direct notice to parents and the online notice, under 16 C.F.R. § 312.4. The sweep flags new data categories collected from children, new third-party disclosures, and changes to the verifiable-parental-consent mechanic. Both of the studio's changes fall on that list. The website policy is still checked too, but it does not substitute for these notices.